An on-call engineer named Olu sees a cleanup job fail with HTTP 403 while it tries to take a former teammate out of a workspace. The job logs only the status number, which leaves him little to report.

The job calls the Claude API's Delete Workspace Member endpoint, `DELETE /v1/organizations/workspaces/{workspace_id}/members/{user_id}`. This endpoint has a specific error code, `sandbox_egress_restricted`, which comes with HTTP status 403. The code is found in the response body, as the value of `error.details.error_code`.

Olu should change the job to parse the body and log that field next to the status. He can then check whether the failure was `sandbox_egress_restricted`. The handler also needs a fallback path, because this endpoint, like any method in the Claude API, can return the general HTTP errors too.